`InitSDK` and `SDKAuth` are the two calls that start a C++ bot in the quick start of the Zoom plugin's `meeting-sdk/linux` skill (anthropics/knowledge-work-plugins). The bot includes `zoom_sdk.h`, uses `USING_ZOOM_SDK_NAMESPACE`, and fills an `InitParam` with the web domain, default logging and heap memory mode for raw audio. After initializing the Zoom Meeting SDK for Linux, it places a JWT in an `AuthContext`, creates the auth service and authenticates.

```cpp
#include "zoom_sdk.h"

USING_ZOOM_SDK_NAMESPACE

InitParam init_params;
init_params.strWebDomain = "https://zoom.us";
init_params.enableLogByDefault = true;
init_params.rawdataOpts.audioRawDataMemoryMode = ZoomSDKRawDataMemoryModeHeap;
InitSDK(init_params);

AuthContext auth_ctx;
auth_ctx.jwt_token = your_jwt_token;
CreateAuthService(&auth_service);
auth_service->SDKAuth(auth_ctx);
```